# Decision guide: Claude Science with Chat and Cowork unified, or in Cowork only?

Claude Science (beta) gives Claude tools for scientific research. It works best when the organization setting **Chat and Cowork unified** is on, which is the recommended choice. A Team or Enterprise organization that leaves the setting off still has a reduced option: Claude Science in Cowork tasks on members' own computers. Cowork tasks in the cloud don't run it.

**Is Cowork only open to you at all?** It isn't if your organization has HIPAA compliance enabled or uses a customer-managed encryption key for only some workspaces. A key covering the whole organization comes with its own steps and limits.

**Which devices do researchers use?** The unified setup runs on web, desktop, and mobile. Cowork only is limited to the desktop app on Mac or Windows.

**Where must code run?** With the unified setup, code runs in the cloud, on your computer, or on a server or cluster. In Cowork only, it runs on your computer without using its GPU, or on a server or cluster over SSH.

**Do people have work in the closed standalone Claude Science desktop app?** Unified users pick up where they left off. Cowork-only users download their files and start a new task.

**How will results be shared?** Unified users share a link to the analysis, while Cowork-only users send teammates the files.

**Are saved API keys or editable plans needed?** Both come with the unified setup, and neither is included in Cowork only.